Overnight, when nobody is using a bakery chain's ordering agent, its server still contacts the Claude API once a minute. The developer on call suspects a runaway session that keeps calling the model.

This is normal behavior for self-hosted Claude Managed Agents when the Claude API is the inference provider, the service that answers the server's model calls. The server checks with the Claude API that its credential for model calls is valid. It does so at startup and then every 60 seconds. To use a different interval, he changes the `health.check_interval` setting.

The checks run no inference. They also carry none of the three ID headers that model calls to the Claude API can carry: `anthropic-managed-agents-session-id`, `anthropic-managed-agents-agent-id` and `anthropic-managed-agents-environment-id`. A steady 60-second rhythm of requests without those headers matches the credential check.